Whether a private message to Claude in Slack costs the organization's usage balance anything depends on whether the sender has connected a Claude account. The usage balance is the amount an Owner funds for Claude Tag on Team and Enterprise plans. If no account is connected, the message can draw from that balance for a limited time. If one is connected, Claude works from the person's own claude.ai account in place of any channel's setup, the seat's usual usage limits govern, and neither the balance nor the organization spend limit is involved. These rules cover Claude Tag's one-to-one DMs; group DMs bill to the balance.